DRACO is a deep research benchmark of 100 tasks across 10 domains, scored from 0 to 100 against expert-written rubrics. Anthropic ran a single Claude Opus 5.5 agent on it through the Claude API at `medium` effort, the model's default, with and without a sentence saying time matters and an elapsed-time clock. With both changes, the typical (median) task took 47% less time at 60% lower cost. Average cost per task fell from $1.13 to $0.44, and the score was 4.1 points lower (95% interval 2.9 to 5.2 lower).